**Q: A colleague told me we must hook up our directory before a Claude for Government deployment is complete, because Readiness lists "Set up SCIM provisioning". Is that actually mandatory?**

No, it's optional. On the Readiness page of the tenant admin portal, an unfinished **Set up SCIM provisioning** check reports one thing: your tenant has no directory connected. It appears among the tenant-level checks next to items such as domains, routing rules and billing, but connecting a directory is your choice. If you decide you want one, this is a step you complete yourself as tenant administrator, and the place to do it is under **SCIM provisioning**.